The **Require trusted devices** setting can cause a new private claude.ai project to start out protected when someone creates it on a trusted device. A protected project, which is a project in the new projects experience, is usable only on devices that people registered as trusted. The setting sits in **Organization settings** in claude.ai, on the Capabilities page under **Remote sessions**. Turning it off later doesn't remove protection from such a project.